Some causes of a slow Claude API application are structural and never appear in a log. Examples include the content of each request and whether it is cached, the number of model calls per task, the work done between those calls, the output the model produces including its thinking, and what is on the user's screen during the wait. To learn these things, a developer reads the code that builds requests and the agent loop that repeats them.